After opening the fundraising dashboard that the Claude app made, Ingrid, a small charity's executive director, finds it well organized but not finished. One tab feels loose, a chart she wanted is absent, and new trustees may not know the metrics. She considers discarding it.

Claude's first version of a dashboard or presentation is best treated as a strong foundation to refine iteratively. The initial output sets up structure and professional design, and chances to improve it show up once she works with the real files. Ingrid should reply with specific requests:

- "Tighten the spacing on the trend analysis tab."
- "Add a chart showing donor acquisition cost over time."
- "Include margin notes explaining what each metric means."

Each round of targeted feedback like this produces increasingly polished results.